A gateway could be reachable from the Mac or from the sandbox supervisors, but not from both: that was the undocumented result reported for NVIDIA OpenShell 0.1.2 by the openshell-policy project in Anthropic's claude-quickstarts repository. The gateway had been published on a host port, as in OpenShell's `deploy/docker/`. Supervisor containers, which use host networking under the docker driver, connected to `127.0.0.1:<port>` and so reached the Linux VM's loopback. They found the gateway only when it also ran on the VM's host network, which the Mac then could not reach. The platform in question was Docker Desktop for macOS.